Under the policy-starter skill (ai-governance-legal plugin, Anthropic's claude-for-legal repository), Claude must list every model policy or guidance document its draft uses in a "Sources" block at the top of the output. Each entry carries a name, a URL, the date accessed and what the draft took from it. Should web search be unavailable, the reviewer note has to say so in these words: "Could not run web search — draft sourced from training knowledge alone, verify against current versions of the cited sources before adopting."